`/draft-content` is a skill in the Marketing plugin for Claude Cowork. It drafts six kinds of marketing material: blog posts, social media, email newsletters, landing pages, press releases, and case studies. Each draft is formatted for the channel it is meant for, and the skill also supplies SEO (search engine optimization) recommendations.